For a school bus routing assistant, a Go developer wants a small routine that prints every part of a Claude API response that the typed struct left without a field. She doesn't know the property names in advance, and her first draft assumed a plain map of strings.

The Anthropic Go SDK collects those properties in `JSON.ExtraFields` on the response struct. Its type is `map[string]respjson.Field`: each key is a property name, and each value is a `respjson.Field`, whose `Raw()` method returns the raw JSON as a string. An ordinary loop covers the whole map:

```go
// message is the result of client.Messages.New()
for name, field := range message.JSON.ExtraFields {
	fmt.Println(name, field.Raw())
}
```

The map is for properties the struct doesn't define. A property that the struct does define has its own `JSON` entry, as in `message.JSON.ID.Raw()`.